**Reading PDFs and overriding the system prompt in Claude Code**

Reading PDFs became supported in Claude Code with version 1.0.58. A different need, replacing the system prompt, was addressed shortly before, in version 1.0.55. The changelog ties that override to print mode (`--print`/`-p`), and the option that performs it is named `--system-prompt-file`.